When nobody can trace which sales came from a given campaign, the honest report says attribution is unavailable and credits no revenue to it by guesswork. The stated concern is practical: made-up attribution has already shifted real spending decisions, according to the skill that sets this rule. That skill is growth-pulse, which Anthropic ships in its Small Business plugin to tell owners whether their marketing and sales are performing, and it directs Claude accordingly with "Do not invent attribution."